# Choosing a Chart Type with create-viz: A Decision Guide

The create-viz skill of the Data Analyst plugin, in Anthropic's knowledge-work-plugins repository, contains a guide that matches data relationships to chart types. It applies when the user has not named a chart type. In that case the skill tells Claude to recommend one based on the data and the question, and to explain the recommendation briefly. The questions below follow that guide.

**Does the data change over time?** A trend over time calls for a line chart. Two variables compared over time call for a dual-axis line chart or a grouped bar chart.

**Are categories being compared?** The guide recommends a bar chart, turned horizontal if there are many categories. A ranking also goes on a horizontal bar chart.

**Do the values add up to a whole?** Part-to-whole composition belongs in a stacked bar or area chart. The guide advises avoiding pie charts unless there are fewer than 6 categories.

**Is the question how values are spread?** A distribution is shown with a histogram or a box plot.

**Is the question whether two variables move together?** Correlation between two variables is shown with a scatter plot.

**Is the data geographic?** The recommendation is a choropleth map, a map whose regions are shaded by value.

**Does the data describe a flow or process?** The guide recommends a Sankey diagram, which draws flows as bands between stages.

**Is there a matrix of relationships?** A heatmap, a grid of colored cells, is the recommended chart.